To work out what a script-defined agent can access in self-hosted Claude Managed Agents, look at the agent that the session uses. The permission policies, credentials, and tools match, and the new agent operates as a thread inside that session. This rule governs dynamic workflows (beta), where an agent writes a script that launches many agents, for instance one per document in a large review.